`bootstrapHeadersHelper` ("Bootstrap headers helper script") is a string key for Claude Desktop on third-party (3P) deployments, available since version 1.32885.1. It holds the absolute path to an executable that prints a JSON object of request headers for the bootstrap config fetch, for example:

```json
{"Authorization": "Bearer …"}
```

Claude Desktop runs the executable with no arguments and reuses what it printed for a few minutes. The printed headers are merged over the static ones in `bootstrapHeaders`, and where both define the same header, the helper's value wins. The key is MDM only.